**Q: If any MDM profile is installed, Claude Desktop ignores the Enterprise Admin Console, right? Ours only has app-behavior keys.**

That's not right for your case. What happens depends on the keys in the profile. When a device's MDM profile contains only app-behavior keys, Claude Desktop on third-party (3P) applies the Enterprise Admin Console's configuration. The exception is the set of keys that Claude Desktop takes from the profile alone; for those, the profile decides, not the console. The app ignores the console when the profile has a key that restricts the deployment mode. A profile with other keys beyond app-behavior keys keeps the device on the profile's configuration until the user moves it by signing in, which requires Claude Desktop 2.37337.0 or later.